A security engineer asks for one company-wide rule that Claude in Slack speaks only when tagged, and plans to count the per-channel quiet settings as a control. Claude Tag (Claude in Slack, on Team and Enterprise plans) has no organization-wide mention-only setting. Its `How Claude participates` choice and its muting commands, such as `!mute`, are guidance that Claude Tag follows and aren't enforced boundaries. For an enforced boundary he should use one of these:

- the spend limit
- the `Who can tag Claude` setting
- a connector blocked under Organization settings › Connectors
- `Enable Claude Tag`, at the top of the Claude Tag admin page, turned off
- a scope's enable switch, `Enable Claude Tag in this workspace` or `Enable Claude Tag in this channel`, turned off (per-scope switches are an Enterprise-plan capability)